**Letting sandboxed commands reach localhost on macOS**

A command that Claude Code runs in its macOS sandbox may need to talk to something listening on a particular localhost port. The December 17, 2026 release, Claude Code 2.1.352, provided a way to permit connections to specific local ports for such commands. The setting that does it is named `sandbox.network.allowLocalPorts`.